MCP credentials for agents that a workflow defines come from the session in Claude Managed Agents (beta): they use their MCP servers with whatever credentials the session resolves for them. What they can reach is bounded by the agent the session runs, since their tools, MCP servers and skills are drawn from its set. They receive the whole set, though the API makes no guarantee of it. Permission policies on the tools remain in force. Agents defined by a workflow, the program the agent writes to run many agents, are known as inline agents.